**Do I still need to split my Claude workflow into several API calls, or is that technique dead?**

It isn't dead, but you need it less often. Prompt chaining means breaking one task into a sequence of Claude API calls. Current Claude models, such as Claude 4.6 and later, handle most multistep reasoning internally through adaptive thinking and subagent orchestration (delegating work to specialized subagents), so a chain is usually unnecessary just to get Claude through a series of steps.

Two situations still justify an explicit chain. One is when you need to inspect intermediate outputs, for example to look at an outline before the full text is written. The other is when you need to enforce a specific pipeline structure, so that the stages run in the order your application defines.